**Q: Claude never saw my async job's output after one failed call through the SDK thread helper. I assumed the helper queues whatever I hand it. Doesn't it?**

It doesn't hold on to messages from a call that failed early. A call to the SDK's helper for Messages API message threads (beta header `message-threads-2026-08-12`) can fail before a response starts, and an API error counts as such a failure. The helper then drops the messages you passed to that call, so an async tool result among them is missing from the conversation. Keep those messages in your own code until a response starts, and pass them to the helper again after a failure. If they include a late result, it still goes in the first message, ahead of any text.